`parent_tool_use_id` is the key to use for a subagent retry indicator in the TypeScript Agent SDK. Such an indicator is built from `subagent_retry`, the `tool_progress` field (Agent SDK v0.3.214 or later) that is present while a subagent waits out an API error backoff. `parent_tool_use_id` is unique per subagent. `tool_use_id` is the wrong key, because parallel subagents from one assistant turn share it, so an update from one subagent could clear another's indicator.

```typescript
const retries = new Map();

if (message.type === "tool_progress" && message.subagent_retry) {
  retries.set(message.parent_tool_use_id, message.subagent_retry);
}
```